Claude for Financial Advisors is an Anthropic plugin that gives financial advisors ready-to-run workflows for Claude Cowork, drawing live data from the tools their firm already uses through third-party connectors. Among those connectors are four for document stores, meaning the places where a firm may keep its files: Google Drive, Box, Dropbox and Microsoft 365. The plugin ships a connector for each of these four. A firm can use whichever of them it has as its document store. The plugin names them as examples and does not prefer one over another.